**Q: A friend told me the people behind You.com both came out of Salesforce's AI research. Is that right?**

Yes. Anthropic's customer story on You.com says the company emerged from the vision of two AI pioneers, Richard Socher and Bryan McCann, and both had worked at Salesforce. Socher was formerly Chief Scientist there, and the story describes him as the fourth most-cited researcher in Natural Language Processing (NLP). McCann previously led AI research at Salesforce and was You.com's CTO when the story was written. Their company grew from a search engine into a "productivity engine" that uses large language models, including Claude.